To work with her network's forward proxy, an engineer at an energy utility built her own container images and pushed them to the company registry. Her deployment for the meter-data connector still names Anthropic's public images.

In a Docker Compose install of a Claude Enterprise MCP tunnel, the `.env` file decides which images run. Each image built for a forward proxy goes into its matching variable, written as a repository plus a digest:

```bash
PROXY_IMAGE=<repository>@<digest>
TUNNEL_CLIENT_IMAGE=<repository>@<digest>
```

`PROXY_IMAGE` is for the `tunnel-gateway` image, which the `setup` and `mcp-proxy` services both use. `TUNNEL_CLIENT_IMAGE` is for the `tunnel-client` image. She updates the variable for each image she built. She also signs in to her registry on every host that runs the stack. A deployment that built no images for its forward proxy skips this step.